# Questions and Answers on the Zoom Plugin's Cobrowse Guide

**What is the Zoom plugin, and what does its cobrowse guide cover?**
It is a Claude plugin that helps plan, build and debug Zoom integrations, found in the partner-built folder of Anthropic's knowledge-work-plugins repository on GitHub. The get-started guide in its cobrowse-sdk skill runs from credentials to a first Zoom Cobrowse SDK session. It covers the customer-initiated session, which it calls "the most common pattern".

**Where are the SDK credentials found?**
They are in the Cobrowse tab. A developer reaches it from the Zoom Workplace account by going to Advanced, then Zoom CPaaS, then Manage, and clicking Build App.

**Which PIN should an agent use?**
The agent should use the PIN delivered by `pincode_updated`, an event of the customer SDK. The guide warns against showing provisional PIN values from backend or session placeholders, and against relying on them. It asks for a single explicit value in the interface, such as one labelled "Support PIN", and only that value goes on to the agent flow.

**How is Bring Your Own PIN switched on?**
Participants authenticate with JSON Web Tokens, and the token payload has an optional `enable_byop` field. A value of `1` enables Bring Your Own PIN. A value of `0`, or no field at all, means it is disabled.

**How is the SDK version selected?**
The version is the last part of the CDN URL that loads the SDK, and it follows semantic versioning. Writing `js/2.13.2` pins that exact version, while `js/2.13.x` takes the latest patch in the range `>=2.13.0 and <2.14.0`. The guide listed 2.13.2 as the current version as of February 2026.